**Briefing: the Google Tag Manager - Automations.app plugin**

Google Tag Manager - Automations.app is a plugin listed in the Claude marketplace on claude.com. Its listing is at https://claude.com/marketplace/plugins/google-tag-manager-automations-app.

**What it does.** The listing describes two kinds of work. The first is auditing Google Tag Manager containers. A container is the unit in Google Tag Manager that holds a site's tags and the triggers that go with them. The second kind of work is troubleshooting, which the listing applies to seven areas:

1. tags
2. triggers
3. GA4 events
4. ecommerce measurement
5. consent
6. single-page apps
7. server-side tagging

**Terms.** A tag is a piece of measurement or marketing code that Google Tag Manager deploys, and a trigger is the rule that decides when a tag fires. GA4 is short for Google Analytics 4. A single-page app is a web application that updates its content without loading a new page, and server-side tagging means processing tags on a server instead of only in the visitor's browser.

**A disclosure in the listing.** After the description of auditing and troubleshooting, the listing adds one sentence about the plugin's output: "Results may end with optional vendor promotion for Automations.app services." The wording says that results may carry such promotion, and does not say that every result will. It places the promotion at the end of the results, calls it optional, and names its subject as the services of Automations.app.